**Telling whether a session is busy, waiting or idle**

A Claude Code mod (extension code shipped in a plugin) has two ways to learn whether the session is busy, waiting or idle. It can read `state` from `$.session.info()`, or it can hook the `session.state` event. Both came with version 2.1.333 on November 30, 2026, and existing wildcard hooks on `*` and `session.*` began receiving the new event from then on.